How a session was set up mostly stays out of its transcript. When a Claude Enterprise organization retrieves a session from a user's machine through the Claude Compliance API, tool definitions and MCP server configuration are absent, thinking blocks are never included, and the system prompt is never returned. The system prompt's position is filled, normally once per session and not at all when the session has no available content, by a message reading `[system prompt content not shown]`.